The Meeting SDK macOS Guide in the partner-built Zoom plugin for Claude, published in Anthropic's knowledge-work-plugins repository, recommends an order of work for integrating the Zoom Meeting SDK on macOS. Step one of its practical guidance reads "Get stable default UI flow first." Step two reads "Add custom UI and advanced controls incrementally." A custom user interface and advanced controls therefore come after the default interface flow is stable, and they are added in increments.